**Q: How does fsi-strip-profile get a slide into a form it can look at? Commands, please.**

The skill, in the investment-banking plugin of Anthropic's anthropics/financial-services repository, makes converting each slide to an image mandatory so that the slide can be visually verified. It gives two commands, run in order:

```bash
soffice --headless --convert-to pdf presentation.pptx
pdftoppm -jpeg -r 150 -f 1 -l 1 presentation.pdf slide
```

The `soffice` command converts `presentation.pptx` to a PDF, and `pdftoppm` then turns that PDF into a JPEG image. The skill tells Claude to examine the rendered image carefully before going any further.